**If I put helper.py in my Claude Code skill folder, does the whole script get read into context like the markdown files do?**

It doesn't. The two kinds of supporting file in a Claude Code skill directory are handled differently. A utility script such as `scripts/helper.py` is executed, not loaded. Reference files such as `reference.md` (detailed API docs) and `examples.md` (usage examples) do get loaded into context, but only when they are needed, not on every run of the skill.

```text
my-skill/
├── SKILL.md
├── reference.md (loaded when needed)
├── examples.md (loaded when needed)
└── scripts/
    └── helper.py (executed, not loaded)
```

So material that Claude should read belongs in reference files, and code that Claude should run belongs in a script.